The public channel is the Claude Tag destination for work that anyone on the team could use. Pick the specific public channel where that work happens and ask Claude there. Colleagues in the channel can then read Claude's answer for themselves instead of asking the same thing a second time.